Plugin marketplace refreshes stopped stripping plugins from new background sessions in Claude Code v2.1.251. When a background session (a Claude Code conversation running with no terminal attached) started while another Claude Code process was refreshing a marketplace, for example a sibling session running the marketplace auto-update, Claude Code kept that marketplace's plugins available. Before v2.1.251, the new session could come up without any of the marketplace's skills, agents, hooks, and MCP servers, and remain without them for its whole run.